# Requiring a tool call with `tool_choice` set to `any`

The Claude API's `tool_choice` parameter controls how Claude uses the tools supplied with a request. It has three types. `auto`, the default, leaves Claude free to call a tool or not. `tool` forces one named tool. `any` sits between them: Claude must call one of the provided tools, but it chooses which. In the Anthropic Python SDK, the setting is passed to `client.messages.create`:

```python
tool_choice={"type": "any"}
```

This option fits an application in which a plain reply has nowhere to go. An SMS chatbot is a clear case. It can communicate with a person only by sending a text message, so every turn should end in a tool call and never in a non-tool response.

The Claude Cookbook "Tool choice" notebook (published May 15, 2024) builds such a chatbot from two tools:

| Tool | Required input | What it does |
|---|---|---|
| `send_text_to_user` | `text` (string) | Sends a text message to the user |
| `get_customer_info` | `username` (string) | Returns the customer's username, email, and previous purchases |

Forcing either tool by name would guarantee that one tool on every request, although some messages need a reply and others need a lookup. With `any`, Claude selects the tool that matches the message.

Model support is limited. Both `{"type": "any"}` and `{"type": "tool"}` count as forced `tool_choice`. Claude Haiku 5.5 (`claude-haiku-5-5`) accepts forced `tool_choice`. Claude Opus 5.5, Claude Sonnet 5.5, and Claude Fable 5.1 reject it with a 400 error.